# Troubleshooting: a command ran outside the sandbox without my approval (TypeScript Agent SDK)

**Symptom.** Your `query()` call sets `sandbox: { enabled: true }` and supplies a `canUseTool` handler to allow or deny tool calls, yet a command executed unsandboxed without the handler approving it.

**Background.** While `allowUnsandboxedCommands` is enabled in the `sandbox` option, which is its default, the model may request execution outside the sandbox by adding `dangerouslyDisableSandbox: true` to the tool input. Claude Code evaluates permissions for each such request. Because these commands have full system access, the handler has to validate the ones it receives carefully.

**Check 1: an allow rule approved the command.** Some unsandboxed requests skip `canUseTool` during permission evaluation. One example is a command approved by an allow rule like `Bash(curl *)`, for which Claude Code does not invoke your handler. Look through your allow rules for one that matches the command.

**Check 2: an `excludedCommands` entry applied.** This is a separate mechanism from the model's request. An entry such as `'docker *'` in `sandbox.excludedCommands` removes a call from the sandbox with no model involvement. Under `allowUnsandboxedCommands`, by contrast, the model has to ask, and its request is subject to permission evaluation. Remove any entry for a command that should stay sandboxed.

**Check 3: the permission mode is `bypassPermissions`.** When `permissionMode: "bypassPermissions"` is combined with `allowUnsandboxedCommands`, the model can run commands outside the sandbox on its own, and no approval prompt appears. The exception is the set of actions that no mode auto-approves. In effect, this pairing allows a silent escape from sandbox isolation. For handler-based gating, use `permissionMode: "default"` and have `canUseTool` test `tool === "Bash" && input.dangerouslyDisableSandbox`.